When a day's downtime export fails to arrive, the claude-for-manufacturing plugin stores null, not 0, in seven places: `oee`, `availability`, `performance`, `downtime_by_reason`, `downtime_minutes_total`, `uncoded_share` and the `downtime` value inside `loss_usd`. The record also sets `data_complete: false` and names the missing export in its `gaps` list. A complete sample day has real figures instead:

```yaml
data_complete: true
gaps: []
oee: 0.712
downtime_minutes_total: 95
```

Both cases appear, as sample data, in the two-day worked YAML example of the plugin's pulse day record contract, which defines the daily per-site record written by `morning-plant-pulse`.